**Q: I'm a student, I mostly know C# from class, and I'd love to get Claude answering questions in a little console app. What do I type in the terminal to get going?**

Three `dotnet` CLI steps give you a project that is ready for the Claude API. Create a console project, move into its directory, and add the Anthropic C# SDK, whose package name is simply `Anthropic`:

```bash
dotnet new console -n ClaudeQuickstart
cd ClaudeQuickstart
dotnet add package Anthropic
```

Then open `Program.cs` and replace its contents with your code that calls Claude. When you are ready to try it, use this from the same directory:

```bash
dotnet run
```

You also need a Claude Console account and a way to authenticate. For local development, signing in with `ant auth login` is recommended; setting `ANTHROPIC_API_KEY` is the other quickstart option.